# Loud breaks and quiet breaks: sorting Claude SDK changes for API version `2026-10-21`

Some changes in the Claude SDK releases for API version `2026-10-21` remove a name, so the old code has nothing left to refer to. Others let the old call run with a different result. This comparison covers Java, Ruby and PHP.

## Names that are gone

- **Java, the major version after v2:** `AnthropicBackend.getBaseUrl()` is removed, and `baseUrl()` supplies the same value.
- **Java:** the `HttpRequest` builder has no `baseUrl(Optional<String>)` overload anymore. The remaining `baseUrl(String)` does not accept `null`, and the getter `HttpRequest.baseUrl()` returns a `String` that is never `null`.
- **Ruby:** the constants `Anthropic::VertexClient::DEFAULT_VERSION` and `Anthropic::BedrockClient::DEFAULT_VERSION` are removed.

## Code that still runs but behaves differently

**Java interceptors**, your code that handles a request before it is sent, need a search for `putHeader("anthropic-version", version)`. That call now adds a second value to the header. Write `request.toBuilder().replaceHeaders("anthropic-version", version).build()` in its place.

**PHP v1** still lets `with()` and setters such as `withAllowedCallers()` take an enum case or the case's value, but the object now holds the value, as its property types already declared. Earlier versions held the case that you passed. The outgoing JSON is unchanged, and so are objects built from a response. The difference shows when you read a property back, because a comparison with the case is false and no exception is raised:

```php
$tool = CodeExecutionTool20250825::with(allowedCallers: [AllowedCaller::DIRECT]);

// False in v1, with nothing thrown
in_array(AllowedCaller::DIRECT, $tool->allowedCallers, true);

// Correct in v1
in_array(AllowedCaller::DIRECT->value, $tool->allowedCallers, true);
```